The `best` field of `_state.json` tracks the strongest round so far in a `/claude-api hillclimb` run, the loop that repeatedly changes a Claude-powered app and re-scores it against a fixed eval. Once a round has been scored, `_state.json` is updated with the new round number. The `best` value is handled differently: it moves only when that round's test score beats the score already held there. A round whose test score ties or trails the leader advances the round number and leaves `best` as it was.